**Worked example: following one Bash call through mods and settings hooks in Claude Code**

Suppose a Claude Code session has three mods that handle `tool.call`, the event for a tool that Claude is about to use. The organization lists `org-front` in its `prependPlugins` setting and `org-back` in `appendPlugins`, and you installed `my-mod`. Managed settings define one `PreToolUse` hook and your project settings define another. Claude asks to run a Bash command.

1. **The managed `PreToolUse` hook runs.** Hooks from managed settings come before the first mod's `tool.call` hook. If this one blocks the call, none of the three mods' `tool.call` hooks runs for it.
2. **The mods run in order of origin.** `org-front` belongs to the first group, which holds the built-in guard `sec-default@builtin` when it loads, the `prependPlugins` mods, and then any other organization mod missing from `appendPlugins`. Your `my-mod` follows in the group of installed mods. `org-back` comes third, and other mods built into Claude Code form the fourth group. Each hook hands the event on by calling `next(e)`.
3. **The project `PreToolUse` hook runs.** Once the last mod has called `next`, Claude Code's own behavior runs the `PreToolUse` hooks from every settings file other than managed settings and from plugins' `hooks/hooks.json`. Had `my-mod` answered with `{ deny: 'the reason' }` and never called `next`, these hooks would not have run. Because it did call `next`, their decision appears in the result that comes back to it.
4. **`tool.check` fires.** This mod event comes after the `PreToolUse` hooks have run. A hook there can return `allow`, but certain permission rules and `PreToolUse` hook decisions can't be replaced by it.